A customer of an online furniture shop asks whether a discontinued shelf bracket fits the new bookcase. Amara, two weeks into her job as a support agent, suspects that the answer is written down somewhere, but she doesn't know which of her company's tools holds it.

The Customer Support plugin for Claude has a command for this kind of search. The plugin researches customer questions across multiple sources, and its `/research` command looks up answers across the user's connected tools, meaning the systems that have been linked to Claude. This suits Amara's problem because she can't name the one place to look, and the command searches across whatever her team has connected. She uses `/research` with the customer's question about the bracket and lets Claude look for the answer in those tools.